To keep requests small, a developer on a piano-tuning service's app plans to send back only the booking outcome, dropping the customer's message and Claude's earlier reply.

The follow-up request on the Claude Messages API should carry the full history in `messages`, in order. First comes the original user message. Next is Claude's previous response as an assistant turn, using `response.content`. Last is the user message holding the `tool_result` block, which reports what the tool returned. Claude Platform's tool use tutorial also passes the same `tools` and `tool_choice` again. In Python, with `customer_text`, `tools`, `response`, `tool_use` and `result` left from the first step:

```python
followup = client.messages.create(
    model="claude-opus-5-6",
    max_tokens=1024,
    tools=tools,
    tool_choice={"type": "auto", "disable_parallel_tool_use": True},
    messages=[
        {"role": "user", "content": customer_text},
        {"role": "assistant", "content": response.content},
        {"role": "user", "content": [{
            "type": "tool_result",
            "tool_use_id": tool_use.id,
            "content": json.dumps(result),
        }]},
    ],
)
```